**How users learn that an SSH host has a time limit**

Users of Claude Desktop 6.6395.0 or later are told up front when a Linux SSH host restricts how long its remote server and Claude Code engines may run disconnected. The notice comes at the very start of the remote session. On a host with the unattended time limit, the session begins with a line such as "This host stops Claude Code after 1 hour when no one is connected."